**Q: As far as I remember, the Anthropic PHP SDK can't change the instructions on a Claude Tag Bundle or even show them. Still true?**

That's out of date. Version 1.9.0 of the Anthropic PHP SDK, released on 2026-11-16, added Update Bundle, the operation that sets a Claude Tag Bundle's instructions. The same release began returning instructions on Bundle, so PHP code can read them as well as write them. Both need 1.9.0 or later. The SDK's Claude Tag endpoints first arrived in version 1.3.0 (2026-10-23), for Claude Enterprise organizations.